A product manager who doesn't write queries has the Atlan data catalog connected to Claude Code and asks what syntax she must learn before she can do anything useful.

The Atlan plugin for Claude Code is used through natural language prompts, so she writes requests as sentences. Its marketplace listing gives these examples, which range from discovery to governance:

- "Search for all tables related to customer revenue"
- "Show me the upstream lineage for the orders_fact table"
- "Create a glossary term called 'Monthly Active Users' with a definition"
- "Set the certification status of the payments table to VERIFIED"
- "Create a data quality rule to check for null values in the email column"
- "List all data products in the Finance domain"

Upstream lineage means the sources that a table's data comes from. She can swap in her own tables, terms and domains.